Some eval cases have an expected answer that code can check exactly, such as `null`, JSON's empty value. When evaluating Claude models, these cases let you put two graders on the same answers and compare results: your code, and the second model that you plan to use for sentences. Do this once as a first test. A match covers only answers that code could check anyway, so reliability on free text still needs its own test, such as hand-grading a sample, before you trust that second model, the LLM judge.